A caterer's price list looks fine in one program, but a client who opens it in Google Docs sees the columns fall apart, and the tinted header row has come out solid black. Anthropic's docx skill lists both problems among the pitfalls of docx-js, the `docx` npm library for creating Word documents. Tables need dual widths: `columnWidths` on the table and `width` on every cell. Both must use `WidthType.DXA`, the unit in which 1440 is one inch, because PERCENTAGE breaks in Google Docs. The column widths must also add up to the table's width. The black header comes from the shading type. The skill says to use `ShadingType.CLEAR` and never `SOLID`, which renders black.